**`pause_turn` plus a resultless advisor block**

`pause_turn` as a `stop_reason`, paired with an advisor `server_tool_use` block that has no result, marks a dangling call to the advisor tool (beta, type `advisor_20260301`, Claude Messages API). The executor model asked the higher-intelligence advisor model for guidance, and that consultation runs when the turn is resumed. One condition applies: no client `tool_use` block in the same turn can be awaiting your result. If one is, the response stops with `"tool_use"` instead.